**Confirming that a new host serves MCP tunnel traffic**

One successful tool call doesn't prove that a newly added Docker Compose host handled it, because a Claude Enterprise MCP tunnel with several installs can deliver a request to any connected tunnel client. So after running `docker compose up -d` and checking the connection, keep making test tool calls while watching the new host itself. Testing is done when its `mcp-proxy` log shows status `200` or `202` on a `request completed` entry.